**Questions and answers: evaluating a voice-ordering feature built on the Claude API**

*The feature returns an order as JSON plus a spoken confirmation. Can one grader cover both?*
Probably not. An eval has to convert the app's output for each input into a score or a pass/fail, and the grading method should fit the shape of that output. The JSON order is a constrained output, so a programmatic check (code such as schema validation or exact match) suits it. The confirmation is open-ended prose with many acceptable phrasings.

*Programmatic checks are free. Why not use one for the confirmation too?*
The rule is to take the cheapest method that really measures the property you care about. Whether a sentence is clear and polite takes judgment, and a substring match would be brittle against valid rewordings. Low cost is not a reason to apply code to a property like that. Use a judge, a grader that reads the output and assesses it.

*What about speed? A correct answer that arrives late is useless here.*
Latency is one of the side-channel metrics, the measurements that the eval runner can log on every case in addition to quality. The others are cost, format adherence when output is structured, refusals, whether the response hit `max_tokens`, tool-call count, and output length in words or tokens.

*Should all seven be tracked?*
Choose by product flow. For voice ordering, latency, output length and format adherence are the likely picks. Also state any hard product ceiling, such as "must answer in under 10 s", when you choose.